Suppose a Team or Enterprise admin sets up Cowork's OpenTelemetry export and leaves both content capture settings unconfigured. With a current version of Claude Desktop, the resulting events hold no captured content such as prompts or responses. They do still list the folders a user connected to a task, because those paths, in `workspace.host_paths`, count as metadata. This default behavior is described as sending metadata only.